The `platform` argument in the Anthropic Terraform provider's `provider "anthropic"` block points the provider at a cloud platform. It takes `"aws"` for Claude Platform on AWS, `"google_cloud"` for Claude Models on Google Cloud (Anthropic managed), and `"bedrock"` for Claude Managed Agents on Amazon Bedrock. Each value brings its own set of required arguments, and the provider's Terraform Registry page lists every argument that the block accepts.